Who decides how much reasoning happens before an answer? On Claude Haiku 5.5 the model makes that call, choosing both when to think and how far to go, and this behavior is active without being turned on. A developer who wants a different depth for a routing step than for a subagent task sets the `effort` parameter, which starts at `medium` on the Claude API. The name for this default behavior is adaptive thinking.